`modernize-verify` in the Code Modernization plugin for Claude Code invents at least ten new inputs and compares old and new code again, which catches a suite that passes only on cases the model chose. The inputs cover boundaries, empty, huge and unusual order, plus malformed records when the user asked for exact behavior, quirks included. It also checks that the tests can fail: a deliberate one-line break, called the canary, must turn tests red, and the comparison itself is checked by changing one byte of an output.